**Our MCP vendor isn't Google, and its login needs a client secret. The Claude admin console won't hold it, so how does the secret reach Claude Desktop?**

The secret stays on each user's device. The Enterprise Admin Console stores client secrets only for Google Desktop app clients, so for any other identity provider you install a script that prints the secret. Put it on every device, in a folder that only administrators can change. Then enter the script's full path in the managed MCP server's **Client secret helper script** field, and set **Authorization server** too, which the helper script requires. The console keeps only that path and not the script, so you distribute the file yourself through your device management.